**Two engineers on a door-latch prototype: a dialogue about Claude Opus 5.6**

**Priya:** I asked Claude Opus 5.6 how the latch, spring, and strike plate work together, and then I asked for a 3D scene of the mechanism.

**Tomás:** Both are new capabilities of that model. It can reason about how physical parts fit and work together, and it can build 3D scenes, simulations, and animated explainers by writing code.

**Priya:** Then I asked how long the scene would take, and it brought up how fast it writes. Who told it that?

**Tomás:** The API did. It adds a short note to the system prompt with the approximate writing speed of Claude Opus 5.6. The model uses that speed for rough time estimates, and it might mention the speed or repeat the note.

**Priya:** My request had no system prompt.

**Tomás:** The model gets the note anyway, and there's no request parameter that removes it.

**Priya:** Am I paying for it?

**Tomás:** You aren't billed for its text. It does count toward the context window, and toward a task budget if you set one.

**Priya:** So the estimate was for the model, not for me?

**Tomás:** Most likely. When you hand Claude Opus 5.6 a task, its estimate usually assumes that it does the work itself.

**Priya:** The prototype plan also said nothing about waiting for parts.

**Tomás:** Plans from Claude Opus 5.6 might omit timelines and waiting periods. If you need a timeline, request one and name the people who will do the work:

```text
Give me a timeline for the latch prototype. Tomás and I will
do the work. Include the time we spend waiting for parts.
```